**Q: A colleague said Anthropic's frontend guide from the re:Invent 2025 demo uses code editor color schemes as design inspiration. Which ones, and what is Claude supposed to do with them?**

The guide lists five IDE/terminal themes: Monokai, Dracula, Tokyo Night, Nord and Everforest. They appear in the `<use_interesting_themes>` block of `prompts/FRONTEND_AESTHETICS_GUIDE.md`, in Anthropic's archived repository `anthropics/riv2025-long-horizon-coding-agent-demo`, under the heading "Reference themes for inspiration." The block's opening instruction explains their purpose: Claude should draw from established design languages and combine them in unexpected ways to create distinctive interfaces. The editor and terminal themes are one of three reference groups, alongside cultural aesthetics and design movements.